**Claude Security GitHub Action: authentication options**

The Claude Security GitHub Action's sample workflows authenticate requests with a Claude API key. The CI documentation of the Claude Security plugin for Claude Code recommends setting up Workload identity federation and using it instead, because it keeps no secret in the repository. Alternative authentication methods are available as well, such as Google Cloud, Bedrock or Foundry; each has its own instructions, which replace the step of creating an API key.